Priya maintains a small library and wants Claude to help on pull requests, but she would like to set every permission of the integration herself instead of accepting a prepared configuration. The setup guide of the Claude Code Action (`docs/setup.md` in anthropics/claude-code-action) covers this case as "Option 2: Manual Setup" for a custom GitHub App, an app she creates and owns in place of the official Claude app. The option is meant for people who prefer to configure the app by hand or who need custom permissions. Because the library lives under her personal account, Priya opens https://github.com/settings/apps and clicks "New GitHub App". A colleague creating the app for an organization would start from that organization's settings and click the same button.